An escape-room chain gives stuck players hints from a Claude API bot that knows every puzzle. The owner asks whether the repeated puzzle text is being reused cheaply, and the developer answers "probably," recalling that a former colleague once set something up.

Two checks replace the guess, and a cost profile makes them together. In the request code, the developer looks for `cache_control` breakpoints, which tell whether prompt caching was set up. In real usage data, she reads `cache_read_input_tokens` and `cache_creation_input_tokens`, which show what caching does in practice. Comparing `cache_read_input_tokens` against uncached input gives the real cache hit rate.

If the app already logs `response.usage` per request, a representative day of logs supplies these numbers at zero API cost; if not, adding that logging is itself a free win. The price of a cache read differs by model, so dollar estimates need the rate for the bot's model.